`HTTPS_PROXY` can carry credentials when Claude Code connects through a proxy that requires basic authentication. The username and password go inside the proxy URL, ahead of the host:

```bash
export HTTPS_PROXY=http://username:password@proxy.example.com:8080
```

Avoid writing the password directly into a script. Environment variables or secure credential storage are the better place to keep it.